**Once Claude has combined my datasets and shown a pattern, what's a good follow-up?**

Ask what to collect next. Claude Academy's AI Fluency for Scientists (beta) reasons that a fresh view of existing data is most valuable when it points toward your next piece of research. It suggests sending this in the same chat:

```
What data should I go and collect that would build on what this analysis suggests? Give me three options. For each one, say what question it would answer and what result would surprise you.
```

You are asking for three candidate directions, each tied to the question it addresses and to an outcome that would be unexpected.